At `xhigh` or `max` effort, Claude Haiku 5.5 cannot run with thinking switched off, and a Messages API request that tries it gets a 400 error. Such a request should use adaptive thinking, either by leaving out the `thinking` field or by naming the type:

```json
"thinking": {"type": "adaptive"},
"output_config": {"effort": "xhigh"}
```

Thinking is the default on this model and consumes part of `max_tokens`, so the limit needs room for it. Developers who want less of it can reduce effort, or, at `high` effort or below, send `thinking: {"type": "disabled"}`.